**Get file metadata (Claude Compliance API)**

`GET /v1/compliance/apps/chats/files/{claude_file_id}` is the Get file metadata endpoint of the Claude Compliance API. It returns descriptive information about a file that is referenced in chat messages, such as its name, MIME type and size, and it does so without downloading the file content. The bytes themselves come from a different call: the sibling `/content` endpoint handles the download.